**Can the `ant` CLI send messages to Claude on Amazon Bedrock?**

*Asked by a chatty developer:* I love poking at models from my terminal with `ant`. I'd like to try Claude Opus 5.6 on Bedrock with global routing, but I can't work out where the AWS region goes. Any ideas?

**Answer:** The `ant` command-line tool takes the region from an environment variable, `ANTHROPIC_BEDROCK_REGION`. Set it and pass a model ID that begins with `global.`:

```bash
ANTHROPIC_BEDROCK_REGION=us-west-2 ant messages create \
  --model global.anthropic.claude-opus-5-6 \
  --max-tokens 1024 \
  --message '{role: user, content: "Hello, world"}'
```

This command calls Amazon Bedrock's `bedrock-runtime` endpoint with `us-west-2` as the region. The `global.` prefix chooses the global endpoint, which dynamically routes requests to regions that have available capacity.